Dmitri schedules overnight jobs for a language-learning app. He hands Claude a big set of practice sentences to generate each evening, and he wants his log to record when each job expires. So far he has left that column blank.

For jobs sent through the Message Batches API, which processes Messages requests asynchronously, the batch object carries an `expires_at` timestamp beside `created_at`. In the example output of the Claude Cookbook's batch processing tutorial (October 8, 2024), `expires_at` was exactly 24 hours after `created_at`: the batch was created at `2024-10-08 00:46:30.694748+00:00` and showed an expiry of `2024-10-09 00:46:30.694748+00:00`.

Dmitri can read both values from each of his own batches with the Python SDK:

```python
import anthropic

client = anthropic.Anthropic()
batch = client.beta.messages.batches.retrieve("msgbatch_01GgqTz9XzriGNHzTSGZsJJ8")

print(f"Created: {batch.created_at}")
print(f"Expires: {batch.expires_at}")
```